Claude Code looked intimidating to Anthropic lawyer Mark Pike when he first encountered it. "The first time I saw Claude Code, it looked like something from the Matrix," he recalled in a December 2025 article, describing lines of code scrolling by. He then typed a normal sentence describing what he wanted, and it worked. Anthropic's guidance for lawyers adopting AI draws on this experience and tells them to use natural language to describe what they need.